An architecture firm's internal C# service uploads scanned drawings and long PDF specifications to Claude on Vertex AI. Marisol, who operates it, sees memory use climb whenever a batch of large files goes out.

Version 1.0.6 of the Anthropic.Vertex package in the Anthropic C# SDK, released on 2026-12-09, addressed this: it made the client allocate less memory for large image and PDF requests. Marisol should update to that release if she is on an older one.

The update had one visible side effect. Request bodies stopped escaping `+`, `<`, `>`, `&`, `'`, backticks and most non-ASCII text as `\uXXXX` sequences. The JSON means the same as before, but the raw text differs. If Marisol has tests that compare request bodies as plain strings, their expected text may need refreshing after the upgrade.